Harvey's three-pillar evaluation process was the method by which the legal AI company tested models for its platform, according to Anthropic's case study. The first pillar was BigLaw Bench, Harvey's proprietary benchmark of real-world legal tasks. Testing in real-world product environments was another. The third consisted of unstructured assessments carried out by both AI researchers and legal researchers.